Vault credentials in Claude Managed Agents (beta) and request headers on OpenTelemetry destinations share two properties on Claude Platform. Their values are write-only, so no API response contains them. Their values are also encrypted with Anthropic's key, even in an organization that has set up customer-managed encryption keys (CMEK). OAuth tokens and client secrets are examples of what a vault credential value holds.